**Medidata and ClinicalTrials.gov connectors for Claude**

Medidata and ClinicalTrials.gov are the clinical operations and regulatory connectors in Claude for Life Sciences. Medidata, a leader in clinical trial solutions, provides the ability to connect Claude to Medidata platform data. ClinicalTrials.gov gives Claude access to the NIH/NLM registry of 500,000+ clinical studies, where it can search trials, analyze endpoints and support research operations.